Checking whether a piece of copy fits the company's voice, follows its style guide and lines up with its messaging pillars is a review job, separate from drafting. A Claude Cowork user with the Marketing plugin has a skill for exactly that check, named /brand-review. Drafting new material belongs to a different skill from that plugin, /draft-content.